**Need an allowlist of model IDs for our Agent Skills feature. What belongs on it?**

Twenty model IDs are supported for Agent Skills through the Claude API, across five families:

- **Opus:** `claude-opus-5-6`, `claude-opus-5-5`, `claude-opus-5`, `claude-opus-4-8`, `claude-opus-4-7`, `claude-opus-4-6`, `claude-opus-4-5-20251101`
- **Sonnet:** `claude-sonnet-5-6`, `claude-sonnet-5-5`, `claude-sonnet-5`, `claude-sonnet-4-6`
- **Haiku:** `claude-haiku-5-5`, `claude-haiku-4-5-20251001`
- **Fable:** `claude-fable-5-2`, `claude-fable-5-1`, `claude-fable-5`
- **Mythos:** `claude-mythos-5-2`, `claude-mythos-5-1`, `claude-mythos-5`, `claude-mythos-preview`

Copy the strings exactly, since two of them carry date suffixes. Skills also depend on the code execution tool, so the model you pick should be one listed in that tool's API support section, and the tool must be in the Messages API request's `tools` array.